To keep employee experiments away from client requests, a museum audio-guide company made one workspace named "staff" and another named "venues" under the same Claude account. Now it wants to extend Anthropic's safeguards program to the venues.

For a company offering Enterprise Frontier Safeguards (EFS) to customers on Claude Platform, that layout falls short. Workspace boundaries inside one organization don't count as separation. The venues' traffic belongs in one organization, and the company's own internal use of Claude belongs in a different one.

The Verification Portal (portal.anthropic.com) helps with this. The setup steps on the **Enterprise Frontier Safeguards** card, under **Programs**, can either create the internal organization or link an existing one. The Organization Admin should decide which organization that will be before reaching the step, because the link can't be undone.